A message can be left waiting in a Claude Managed Agents session with async tools (beta) while its thread still reports `running`. One cause is that the thread has asked another model for advice, and the message waits for that advice. The model being consulted is an advisor model. Like the thread of an outcome evaluation, an advisor's thread is one where async tools do not apply.